**Claude Fable 5 and Claude Mythos 5 as downgrade targets**

Claude Fable 5 and Claude Mythos 5 can't use reasoning that their 5.2 successors wrote. If a router or fallback hands a Claude Fable 5.2 conversation to Claude Fable 5, the older model works without Claude Fable 5.2's thinking blocks. In the Mythos line, which is the same pattern, the API removes Claude Mythos 5.2's thinking blocks when the request goes to Claude Mythos 5, and the request completes successfully rather than failing.